**Q: So when I paste my service-account key into the Claude Tag BigQuery form, I assume Claude gets the key in its sandbox and signs in with it?**

That isn't how it works. Neither the model nor the sandbox is given the key. A component called Agent Proxy holds the service-account key you uploaded to the Claude Tag BigQuery connector. Agent Proxy exchanges that key for an access token and injects the token at the network boundary, so Claude's calls to BigQuery are authenticated without Claude ever seeing the key. Those access tokens carry only Google's `cloud-platform.read-only` scope.